Two breakdowns can be requested together by repeating a single parameter: `group_by[]=workspace_id&group_by[]=description` splits Claude costs by workspace and by description in one response. The rest of the request is a pair of timestamps and two headers, `anthropic-version: 2026-10-21` and `x-api-key` holding an Admin API key.

```bash
curl "https://api.anthropic.com/v1/organizations/cost_report?\
starting_at=2025-01-01T00:00:00Z&\
ending_at=2025-01-31T00:00:00Z&\
group_by[]=workspace_id&\
group_by[]=description" \
  -H "anthropic-version: 2026-10-21" \
  -H "x-api-key: $ANTHROPIC_ADMIN_KEY"
```

This is a query to the Cost API, the cost endpoint of the legacy Usage and Cost API that Claude Console organizations can use.